**Most gateway settings in self-hosted Claude Managed Agents list a `CMA_` variable. Which ones don't, and is there any YAML gotcha with them?**

Three of the model gateway settings can be set only in the YAML settings file:

- `inference.gateway.model_map`, which maps agent-facing model IDs to gateway IDs.
- `inference.credentials.exchange.params`, a map of up to 16 extra request parameters for the token exchange.
- `inference.credentials.exchange.headers`, a map of extra headers for the token endpoint.

The gotcha is quoting. Quote every value in `model_map` and `exchange.headers`, as you would in `inference.headers`, where an unquoted value that YAML doesn't read as text (such as `true` or `0042`) stops the server from starting. The file is `compose.config.yaml` with Docker Compose, or the `server.config` Helm value on Kubernetes. The two `exchange` maps apply only with the `oauth_exchange` supplier.